A finance director is preparing for a loan closing and reads a well-formatted resolution in a draft of the board's minutes. The wording looks official, so she asks whether that means the approval is legally good enough for the transaction.

The format does not settle it. The board-minutes skill in Anthropic's corporate-legal plugin does not determine whether a resolution is legally valid or sufficient. It drafts in house format, meaning the company's own structure and wording as learned from its seed minutes, the sample minutes that serve as the template. That is why the draft uses the company's usual phrase, whether "RESOLVED, THAT", "BE IT RESOLVED" or "RESOLVED" alone.

On adequacy, the skill says that "legal judgment on adequacy is the attorney's call." She should take the resolution to the company's attorney, who decides whether it is valid and sufficient.